`"use_cache": false` on the Claude API's web fetch tool (`web_fetch_20260309` or later) skips cached content and retrieves a fresh copy, at the cost of higher latency. Because of that cost, the setting should be reserved for two situations: the user explicitly requests fresh content, or Claude is fetching a rapidly changing source. In other cases, leave `use_cache` at its default of `true`.